`~~product analytics` stands for the tool a user connects in the Product analytics category of the marketing plugin, which Anthropic publishes in anthropics/knowledge-work-plugins. Amplitude is the MCP server included for this category. The other options listed are Mixpanel and Google Analytics. It is a separate category from Marketing analytics, which has its own placeholder, `~~marketing analytics`.